A bioinformatician works on three computers: two workstations with different GPU software and a laptop with no GPU. He wonders which PyTorch build belongs on each. According to the environment reference in the scvi-tools skill of Anthropic's Bio-Research plugin, the first step is to check the CUDA version with two commands:

```bash
nvidia-smi
nvcc --version
```

PyTorch is then installed from the index that matches. The command is the same each time except for the last part of the URL:

```bash
# CUDA 11.8
pip install torch --index-url https://download.pytorch.org/whl/cu118

# CUDA 12.1
pip install torch --index-url https://download.pytorch.org/whl/cu121

# CPU only
pip install torch --index-url https://download.pytorch.org/whl/cpu
```

The match matters because the reference lists PyTorch/CUDA incompatibility as the cause of a `Version mismatch` issue. His laptop takes the `cpu` build.